`configs` is an array inside the `agent_toolset_20260401` entry of Claude Managed Agents (beta); the C# and Go SDKs spell it `Configs`. It disables specific built-in tools or overrides their settings. Every entry is identified by `name`, which holds a tool name such as `bash` or `web_fetch`. An optional `type` field with the same value is also accepted.

```json
{
  "type": "agent_toolset_20260401",
  "configs": [
    { "name": "web_fetch", "type": "web_fetch", "enabled": false }
  ]
}
```